**Q: My team is split across several editors and nobody wants to switch. I heard Money Forward's engineers kept their own IDEs when they adopted Claude Code. True?**

That's correct. Money Forward, a Japanese financial software company, has a diverse ecosystem of IDEs (integrated development environments), and Anthropic's case study says Claude Code's CLI-based architecture proved essential for it. CLI means command-line interface. Engineers there can use Claude Code with WebStorm, JetBrains IDEs, RubyMine and VS Code without changing their preferred tools. The work they use it for includes full feature implementations, large-scale refactoring, automation of pull request reviews and an automated onboarding system.